**Tracking a dream's progress in the Claude API**

Because a dream in the Claude Dreams API runs asynchronously, the request that creates it returns before the reorganized memory store is ready, and the caller polls to find out how far the job has gotten. Five lifecycle states are possible. Two of them mean the job has not ended: `pending` and `running`. Three end the polling: `completed`, `failed`, and `canceled`. The current state appears in the dream object's `status` field, whose type is `BetaDreamStatus`. This beta API is in research preview, and its request and response shapes may change without the deprecation period that stable endpoints get.